# Briefing: Anthropic's April 2026 connectors for everyday life

**What happened.** On April 23, 2026, Anthropic announced that it was expanding what people can connect to the Claude apps. A connector links Claude to an outside service so that Claude can access that service on the user's behalf. Alongside the work tools people already used, they could now connect apps they use throughout the week, including AllTrails, Instacart, Audible, Tripadvisor and Intuit TurboTax.

**Which apps arrived.** Fifteen everyday-life connectors became available that day:

- AllTrails
- Audible
- Booking.com
- Instacart
- Intuit Credit Karma
- Intuit TurboTax
- Resy
- Spotify
- StubHub
- Taskrabbit
- Thumbtack
- Tripadvisor
- Uber
- Uber Eats
- Viator

Anthropic said that more were on the way.

**What else changed.** The same announcement described a change in how connectors show up in conversations. In the Claude apps, Claude now suggests the right app for whatever the user is doing. Anthropic's examples were finding a reservation, adding to a grocery cart and identifying a flight. The suggestions draw on what the user has told Claude: their preferences, their context and the conversation itself.

**Who could use it.** At the time of the announcement, connectors were available on all plans, and mobile was in beta. The full list of connectors is at claude.ai/directory/connectors.